# Decision guide: can this EFS workspace take real traffic yet?

Customer-owned storage in Enterprise Frontier Safeguards (EFS, in beta) keeps a workspace's Sealed Safety Data in your own bucket, but putting a workspace on a bucket does not take effect right away. The questions below cover a workspace that was just moved to a Google Cloud Storage bucket.

**Is the Active status your only evidence?** Then hold off. The bucket can show **Active** in the Claude Console before any object arrives. Look for new objects under the bucket's `slab/` folder instead.

**Does another workspace already send data to this bucket?** If so, new objects tell you nothing about the workspace that you just moved. Ask your Anthropic account team before you send real traffic.

**Have new objects arrived, with no other workspace sending to the bucket?** Start a 10-minute wait from that point, because Anthropic's servers don't all adopt the change together. Until the wait ends, send only test requests without sensitive data, as Sealed Safety Data might land in Anthropic-managed storage.

**Is this an existing Legacy Zero Data Retention (ZDR) workspace getting its first bucket?** On Claude Platform, this case is an exception to that risk. Until the change takes effect, Anthropic retains no more of the workspace's data than it did on Legacy ZDR.

**Do you also expect Transcripts or Safety Cases in the bucket?** The `slab/` listing can't settle that. Objects there show the arrival of Sealed Safety Data only.